**Q: Our workloads have been sharing one Claude API key. I heard the Claude Platform now has a way to give each one its own identity. Is that true?**

Yes. Alongside the general availability of Workload Identity Federation (WIF) on June 17, 2026, Anthropic introduced service accounts to the Claude Platform. A service account lets each workload have its own identity, its own roles and its own audit trail instead of a shared API key. Service accounts tie into WIF through federation rules: a rule binds an external identity, such as an AWS IAM role, to a service account, and the short-lived access token that the workload receives is bounded by that service account's roles.